**Q: Should I abandon the turn when my backend errors out?**

Claude's script is paused on a `query_database` call and the query died on a table lock. I have no rows to give it. Start over?

**A:** There's no need to. Under programmatic tool calling on the Claude API, where Claude calls your tools from code in the code execution container (`code_execution_20260120` or later), you can report the failure as the result. Put the message in the `content` of the `tool_result`:

```json
{
  "type": "tool_result",
  "tool_use_id": "toolu_abc123",
  "content": "Error: Query timeout - table lock exceeded 30 seconds"
}
```

The running code receives that string and can handle it. Send the block in a `user` message containing only `tool_result` blocks, with no explanatory text block beside it.